A long-term bearer token is a type of Amazon Bedrock API key that can be used to call Claude in Amazon Bedrock without signing requests. It remains valid until its expiration date, and a token with no expiration date never expires. The token belongs to an IAM user and holds that user's permissions. AWS recommends this type for exploration only.